The joint-reporting rule in `/claude-api latency-optimize`, the claude-api skill's subcommand for reducing waits in Claude API applications, says what every optimization result must contain: the time in seconds, the effect on quality and the cost, all in one report. The rule has a second part for gains that are bought with money. If a result depends on paying more, the report places beside it the result that the changes adding no cost achieve by themselves.